# Code review: an error logger that assumes too much

This Python helper logs failures from the Claude Admin API for project tags (beta). `body` is the parsed JSON response.

```python
def describe(body):
    code = body["error"]["details"]["error_code"]
    return f"Tagging failed: {code}"
```

It was tested against this response only:

```json
{
  "type": "error",
  "error": {
    "type": "invalid_request_error",
    "message": "tags: every key must name a tag key defined in claude.ai's settings",
    "details": {
      "error_code": "unknown_tag_key"
    }
  },
  "request_id": "req_018EeWyXxfu5pfWkrYcMdjWG"
}
```

**Comment 1: `details` is often absent.** Many `400` and `403` errors carry a code, but most other errors, `404` among them, have no `details` object, so the lookup raises `KeyError`. Suggested change:

```python
code = body["error"].get("details", {}).get("error_code")
```

**Comment 2: explain the cases with no code.** A `403` without one means that the Admin API key lacks a needed scope. A `400` without one means a malformed body or query parameter, a broken limit (tag keys in a request, or tags on a project), or an ID missing its expected prefix, such as one copied from a classic project's URL.

**Comment 3: add hints.** For `unknown_tag_key`, a name in `tags` isn't among the organization's tag keys, so list them and match `key` exactly. For `invalid_tag_value`, a value breaks a rule for values and must be replaced with one that complies. `tag_key_archived` means that the key itself is archived.

**Comment 4: don't promise a culprit.** These errors never identify the offending tag. Finding it takes one request per tag, and since each accepted request takes effect, the project may be left partly tagged.